**The diff shows removed messages but the header names no cause**

A pair of Claude API requests compared with `prefix_diff.py` may show `messages[i..j] removed` or `replaced by 1 message(s)` while the preserved thinking diagnosis offers nothing specific. Those attribution lines identify what happened, and the remedy is the one for truncation or compaction. The API falls back to a generic label for a shortening it cannot name precisely and for multiple simultaneous edits: pattern `unknown`, kind `blocks_removed` or `blocks_replaced`.